**Whose data appears when a teammate opens my Claude artifact?**

A teammate who opens your artifact sees data through their own connected apps, so a source they lack access to produces an error in that part and your data stays out of view. To show people in your organization results that come from your connection, the feature that does so is a Claude Data dashboard shared with live sharing. Apart from that case, viewers of shared Claude artifacts use their own access.